**Fully ending a brokered Microsoft 365 sign-in for Claude Desktop**

To end a sign-in that went through the operating system's identity broker, an administrator can revoke the user's sessions in Microsoft Entra, or the work or school account can be removed from the device. Windows lists it in Settings under **Accounts → Access work or school**, and macOS handles it in Company Portal. One of these steps is needed because the operating system manages that account. In Claude Desktop on 3P, the **Disconnect** menu item on the local Microsoft 365 connector's row signs the user out and deletes the stored tokens, but leaves the account on the device.